A pricing analyst at a cosmetics brand wants the back-office assistant to run code in a hosted sandbox to crunch her sales numbers, and her IT team runs on AWS Bedrock. In Anthropic's commerce-agents repository, that feature is hosted code execution, switched on with `analysis_use_code_execution` in merchant deployments that have `enable_analysis` on. It mounts the `code_execution_20260120` server tool. Only the Anthropic API and Microsoft Foundry deployments hosted on Anthropic serve that tool. GCP Vertex AI, AWS Bedrock, and an in-house gateway do not support it, so her team's Bedrock setup cannot offer the hosted sandbox. Analysis is still possible there through the repository's other method, `execute_analysis_query`, which is supported on all five platforms.